**Q: Half our staff use Claude Desktop through claude.ai and half go through our own inference provider. Do I need two separate templates?**

One is enough. The window at **Developer → Export Configuration Template…** has two options under **Settings to include**. **Standard Claude Desktop** covers devices that use Anthropic's models through claude.ai, and **Third-party inference** covers devices that use your organization's inference provider. With both kinds of device in the fleet, keep both options selected so that a single template covers them all. Both boxes are checked when the window opens, so for your mixed fleet you leave them alone; clear one only if you don't need its settings.